**Q: Upgraded to the Claude Java SDK v3. `MessageParam.Content` is missing, and so is `asBlockParams()`. Replacements?**

The nested `MessageParam.Content` class became a top-level class, `MessageContentParam`, in v3 (API version `2026-10-21`). On that content class, the name fragment `BlockParams` changes to `ContentBlockParams`. In beta, the fragment being replaced is `BetaContentBlockParams`.

Five methods are renamed this way:

- `ofBlockParams` becomes `ofContentBlockParams`.
- `blockParams()` becomes `contentBlockParams()`.
- `isBlockParams()` becomes `isContentBlockParams()`.
- `asBlockParams()` becomes `asContentBlockParams()`.
- The visitor's `visitBlockParams` becomes `visitContentBlockParams`.

If you implement the visitor, rename your method there too.